AppFollow AI Toolkit, a plugin in the Claude marketplace, includes one connection and six skills. The connection is listed as Appfollow and connects to `mcp.appfollow.io`. The six skills are:

- `aso-audit`
- `competitors`
- `feedback-analysis`
- `keyword-tracking`
- `search`
- `using-appfollow`

Together these parts make up the plugin's analyst workflows over the AppFollow MCP (Model Context Protocol).